**The forecast in Anthropic's Cowork sales webinar is a Monday report built only from Salesforce, right?**

No, both details are off. The workflow shown in Anthropic's webinar "How Anthropic's sales team run their week with Cowork" is a Friday forecast, and it is pulled from two systems: Salesforce and BigQuery. Claude Cowork produces it in the format that leadership already expects. The forecast is one of three weekly-use workflows that the webinar names, the other two being a daily briefing and an overnight routine for scoring accounts.